A Code session in Claude Desktop that opened in the Normal view after an update, although the user had picked a different view earlier, may have been affected by a removal on 2026-09-04. In v1.46388.1 the session's Transcript view menu lost one entry, and sessions set to it switched to Normal. The entry that was taken out was Summary.